When choosing where to create an Amazon S3 bucket for a workspace's Sealed Safety Data, you are allowed to pick a cloud account that already contains other buckets. Anthropic's preferred choice for customer-owned storage in Enterprise Frontier Safeguards (EFS, beta) is narrower: an account with nothing but that one bucket, never used for customer-owned storage by a different Anthropic organization. Such an account is called a dedicated account.